**Briefing: The Areta Plugin**

**What it is.** The Claude marketplace lists Areta as a plugin, on the page claude.com/marketplace/plugins/areta. The tagline on that page reads "Bring your real-life context to Claude."

**Where its content comes from.** Areta's listing describes a plugin built around a wearable device. Conversations that the user's wearable captures are turned into memories, and the listing says that the user can come back to these memories and build on them.

**Suggested uses.** Three uses of Areta with Claude are proposed in the listing:

- A user can reflect on their week.
- A user can recover commitments.
- A user can develop a project from the goals and constraints they have already discussed.

The third suggestion starts from goals and constraints that were spoken about earlier, which fits the listing's account of memories as something to build on.

**Tools.** Areta provides five tools, which the listing names in this order:

1. `fetch_transcript`
2. `get_live_context`
3. `list_memory`
4. `search_memory`
5. `read_memory_notes`

Three of the five names contain the word "memory": `list_memory`, `search_memory` and `read_memory_notes`. The remaining two are `fetch_transcript` and `get_live_context`.